# Reference: what customer-inquiry-intake outputs

The `customer-inquiry-intake` skill of the Claude for Manufacturing plugin turns a customer's request for quote (RFQ) into the following documents.

| Output | Contents |
|---|---|
| Intake form | Follows `shared/contracts/intake-form.md`, in exactly the shape that the `quote-build` skill consumes |
| Open questions | Plain, sendable email text |
| Missing register | For what was never stated: the field, why it matters, where it should have come from |
| Ambiguous register | For what was stated more than once: every value with its source, and why the difference matters |
| Bid/no-bid recommendation | Reasoning and the specific constraint violations; marked provisional while questions are open |
| Staleness notice | Given where the configured interval has passed with no reply |

**Form contents.** For the whole inquiry, the form holds customer and contact, RFQ reference, dates received and due, and commercial terms as stated (payment, freight, packaging, liability). Each line holds part and description, revision, quantities with their breaks, material, key specs and tolerances with their reading basis, finish, certifications, delivery date, estimated annual usage for a repeat part, geometry inputs and geometry path. A customer term that clashes with the plant's standard is flagged and never silently accepted.

**Form layout.** The form follows the summary and does not replace it. It is a table of field, value, source and reading basis, not a YAML block, and it uses the real field names: `geometry_path: C2`, and `reading_basis` and `source_ref` for each tolerance. `quote-build` and the estimator check those fields, and "a field nobody printed is a field nobody checked."

**Delivery.** Each document appears in the reply in full, since a document kept only on disk has been neither seen nor checked. An extra Word or Excel copy is fine, never `.txt`. Records for other skills are saved and summarised, memory blocks go where the plant's memory lives, and an approver's name is asked for.